Consolidation, in Claude Managed Agents (beta), means reopening a dropped event stream, fetching the event history, and removing duplicates by event ID. The history fetch returns the buffered events emitted during the gap. Live-preview deltas (`event_delta`) that were missed are gone, with no way to request them again. In Python the two calls come in this order:

```python
stream = client.beta.sessions.events.stream(session_id=session_id)
history = client.beta.sessions.events.list(
    session_id=session_id,
)
```